Which credential should a look-but-don't-touch tool get? An engineer at a landscaping franchise is building a small command-line utility that prints Claude's settings for a Slack channel, and he wants to request no more permission than it needs.

The utility performs a Claude Tag settings audit through the Claude Tag API, which is in beta and open only to Claude Enterprise organizations. It needs an Enterprise Admin API key, and an audit requires just one scope, `read:claude_tag`. He places the key in the `ANTHROPIC_API_KEY` environment variable and builds the Python client without arguments:

```python
import anthropic

client = anthropic.Anthropic()

channel = client.beta.organization.claude_tag.slack_channels.retrieve(
    "slch_011CZkZmRt4vNq8sHbYw2KdX",
    include_inherited=True,
)

print(channel.settings.instructions)
```

The same scope is enough for the rest of an audit, such as listing where access is attached.